**Q: Reading a project doc and deleting it give me differently worded 404s in the Compliance API. Bug?**

That's expected. For a text project document (`claude_proj_doc_...`) that doesn't exist or was deleted, the wording depends on the endpoint. The document content and metadata endpoints respond with:

```text
No project document found with the provided id.
```

Calling `DELETE /v1/compliance/apps/projects/documents/{document_id}` produces the longer form:

```text
No project document found with the provided id, or it has already been deleted.
```

Both are HTTP 404 with type `not_found_error`, and the cause behind them is identical. Branch on the status code and `error.type` in your code, since message strings might be reworded while those values are part of the API contract.